**Q: I'm new to PDF forms. When the anthropics/skills pdf skill extracts fillable fields, how does it describe checkboxes, radio buttons and multiple choice fields?**

Each of those types gets extra properties in the JSON written by `extract_form_field_info.py`. A checkbox has `checked_value`, the value that checks it, and `unchecked_value`, the value that unchecks it. A radio group (type "radio_group") has a `radio_options` list, in which every option holds a `value` that selects it and a `rect`, the bounding box of that option's radio button. A multiple choice field (type "choice") has a `choice_options` list, and every option there pairs a `value` that selects it with `text`, the option's display text.